Two teams share the Claude setup for a city parking app. A developer on the payments team edits a stored secret so that it points at the meter service's address, gets a conflict, and is tempted to overwrite whatever is in the way.

In the Claude Tag API, a beta limited to Claude Enterprise organizations, the stored secret is a credential inside a Bundle (which also holds instructions, repositories, plugins and domain entries). The conflict is `credential_already_exists`, status `409`: a different credential in the Bundle has the same `allowed_hosts` and `path_prefixes`.

This request wasn't a resent add, so the developer should first read the credential whose ID is in `error.details.credential_id`. It might hold the other team's secret, and that secret can't be restored after a change. Meanwhile, the refused update altered nothing about where the payments credential applies: it keeps its old hosts and paths.